**Owner setting for personal cloud environments in Claude Code on the web**

An Owner setting for Claude Code on the web, added in version 2.1.347 on December 14, 2026, turns off personal cloud environments. It is available on Team and Enterprise plans. Once personal environments are off, members can start new sessions only in cloud environments that are shared with the organization.